A staff scientist plans to try four different models and assumes that one data preparation call will serve them all. In scvi-tools 1.x it will not, because each model has its own setup method, as the environment reference in the scvi-tools skill of Anthropic's Bio-Research plugin shows:

```python
# scVI
scvi.model.SCVI.setup_anndata(adata, layer="counts", batch_key="batch")
model = scvi.model.SCVI(adata)

# scANVI
scvi.model.SCANVI.setup_anndata(adata, layer="counts", batch_key="batch", labels_key="cell_type")

# totalVI
scvi.model.TOTALVI.setup_anndata(adata, layer="counts", protein_expression_obsm_key="protein")

# PeakVI
scvi.model.PEAKVI.setup_anndata(adata, batch_key="batch")
```

All four methods are named `setup_anndata`, but each is called on its own model class with its own arguments. For scVI, the setup call comes before the model is created. The scANVI call takes the same arguments as scVI and adds `labels_key="cell_type"`. The totalVI call pairs the counts layer with `protein_expression_obsm_key="protein"`, and the PeakVI call passes only `batch_key="batch"` after the data.